A product manager suspects that the main dashboard of her company's analytics app has become slower over the last few weeks. Individual recordings won't settle it; she wants numbers across a month, and she wants them while sitting with a developer who has Claude Code open.

In the LogRocket plugin for Claude Code, the `build_metric` tool queries LogRocket analytics data directly, which suits a question about trends. The plugin's listing includes an example prompt that matches her case almost word for word: "Build a metric showing page load times for /dashboard over the past month". The developer can type that sentence to Claude, changing the path or the period if their page or timeframe differs.